**Progress updates and thinking titles**

Progress updates are short notes that Claude writes between tool calls. They come back as text, and the reasoning itself stays hidden. Thinking titles are brief status lines stating what Claude is working on, and they are streamed during thinking. Both belong to the thinking features of Claude Platform, where Claude works through a problem in thinking blocks before answering. They differ in when they appear: one between tool calls, the other while Claude thinks.